**Container ID: what it is and how to pass it back (Python SDK)**

A container ID identifies the sandbox in which the Claude API code execution tool ran. A request without `container` gets a new container, and the Python SDK exposes its ID as `response.container.id`. Supplying it later lets Claude see earlier files. Containers expire 30 days after creation, and referencing an expired one returns an error.

```python
client = anthropic.Anthropic()
tools = [{"type": "code_execution_20250825", "name": "code_execution"}]

response = client.messages.create(
    model="claude-opus-5-6",
    max_tokens=4096,
    messages=[{"role": "user", "content": "Save a random number to '/tmp/number.txt'"}],
    tools=tools,
)
later = client.messages.create(
    container=response.container.id,
    model="claude-opus-5-6",
    max_tokens=4096,
    messages=[{"role": "user", "content": "Square the number in '/tmp/number.txt'"}],
    tools=tools,
)
```